While editing her plugin in a Claude Code session, Noor asked Claude to run the plugin's tests for her. When she runs them herself she gets a web link to the results. This time no link appeared, and the output said `kept local`.

That is the default for `claude plugin eval` (Claude Code v2.1.269 or later) when a Claude Code session starts the run, such as when you ask Claude to run the suite. The HTML report stays on disk, and the `Report:` line says `kept local`.

To publish the report from such a run, Noor asks Claude to add `--publish-report` to the command:

```bash
claude plugin eval . --publish-report
```

Reports are published as private artifacts, which applies when you're signed in with a claude.ai subscription and artifacts are available for your account.